**Questions about workers in the Compose stack**

These answers apply to self-hosted Claude Managed Agents on the development Docker Compose stack, where workers run each session in its own sandbox container.

*How many sessions can have a container at once?* Ten. The stack launches 10 workers, each limited to one session's container at a time. When every worker is taken, tool calls from other sessions wait.

*When does a session get its worker?* It takes a free one as soon as it is created. If no message ever arrives, it keeps that worker for up to an hour.

*How do I tell missing workers from busy ones?* Both leave a tool call unfinished. Run `docker compose logs sandbox` to see the workers' log, since the cause may be that none is polling the environment. If they are running, count the containers with `docker ps --filter label=cma-server.sandbox`. Ten containers means the pool is full.

*How do I free a worker?* Archive sessions you aren't using. This prints the session ID for each container:

```bash
docker ps --filter label=cma-server.sandbox --format '{{.Label "cma-server.session"}}'
```

Switch to the terminal configured for the `ant` CLI, leave the chat with Ctrl+C, and run this for each unneeded ID:

```bash
ant beta:sessions archive --session-id <session-id>
```

*Why isn't my stuck session in that list?* It has no container until a worker picks it up. Reconnect with `ant beta:sessions connect "$SESSION_ID"`, where `SESSION_ID` holds its ID, and the tool call completes once a worker takes the session.